A festival-planning company runs two things on Claude Platform: a chat helper for vendors that calls the Messages API through the Python SDK, and a scheduling agent built on Managed Agents. The developer wants one backup-model setting to catch declined requests in both.

Client-side fallback can serve only the first. It is available on the Messages API alone and doesn't apply to Managed Agents, where the refused turn needs its own handling, as the Refusals and fallback guide explains.

For the vendor chat, the method matters as well. The feature is in beta, and its middleware handles calls to the SDK's beta Messages methods. After adding `BetaRefusalFallbackMiddleware` to the client, the developer sends vendor questions through `client.beta.messages.create(...)`, or through `client.beta.messages.stream(...)` when streaming.